**Exactly which calls get refused when our encryption key is out?**

*Need a list for the runbook. Plugins API, Claude Enterprise, customer-managed key.*

Four kinds of request return `400` with the error code `cmek_key_disabled` or `cmek_key_network_blocked` while the customer-managed encryption key is unavailable:

```
GET  /v1/organizations/plugins/{plugin_id}/versions/{version}/content   (download an archive)
POST /v1/organizations/plugins                                          (create a plugin)
POST /v1/organizations/plugins/{plugin_id}/versions                     (create a version)
POST /v1/organizations/plugins/{plugin_id}                              (change the served version)
```

Add two notes to the runbook. Deleting a plugin in the library marketplace can also fail, with `400 cmek_key_disabled`, and the plugin then remains in place. Any of these requests can return `503` as well. Reads and lists normally keep working, with the encrypted fields as `null`, and installation settings work normally.